# Lecture notes: three states of a server tool call in the Claude API

A server tool, such as web search, is one that Claude runs internally. A client tool is one that the developer's code runs and answers with a `tool_result` block. For an application using `claude-opus-5-6`, a server tool call can show up in three states, and each asks something different of the developer.

**State 1: completed.** Claude has run the tool and worked the results directly into its response. No further user interaction is required.

**State 2: errored.** The tool ran into a problem, for instance a network issue during a web search. The API reports the error inside that tool's result block. The developer sends no error result. In most cases Claude carries on by trying another approach or by explaining the situation to the user.

**State 3: pending.** The response contains a client `tool_use` block together with a `server_tool_use` block that has no result block. The server call is unfinished, and a later response delivers its result. The developer replies under two constraints:

- The user message holds only the `tool_result` blocks for the client tools.
- The `tools` array stays the same.

For a server tool that Claude called directly, this reply is the request on which the API runs the tool, and the next response opens with the tool's result block.

**Caution for state 3.** Text placed after the client results ends the turn early. With a directly called server tool, the request then fails with a 400 error that names the unresolved server tool.